**Worked example: diagnosing a founder bottleneck**

Consider a hypothetical founder whose startup has reached what Anthropic's Founder's Playbook calls the Launch stage. She measures the company against the guide's three exit criteria: growth that is repeatable and channel-driven, a product that can handle production workloads, and operations that run without founder bottlenecks.

Suppose the first two hold. User acquisition is predictable. The infrastructure is hardened, security and compliance are in order, and reliability has held under real production conditions as well as tested ones, which is how the playbook defines handling production workloads.

The third criterion requires that processes exist, that automation is in place, and that the founder is no longer the one personally handling support, triage, sprint planning or reporting. She checks her month against the telltale signs the guide lists:

- A decision that should have taken an hour sat for a week before she got to it.
- Support requests piled up because she alone knew the answer.
- A recurring report went out only when she remembered to send it.

All three signs are present, so the company has not met the exit condition. The playbook notes that the move from doing the work to designing the systems that do the work rarely has a clear moment, which makes it easy to miss.

Its remedy is an all-out audit of everything the founder personally handles, from the tiniest task to the highest-stakes decision. She lists each item and asks whether it can be systematized, whether it can be delegated, or whether it still merits her time. In her case the recurring report is a candidate to systematize, routine support answers can be delegated, and the high-stakes product decision stays with her.